Read-only or read/write: those are the two access levels a person can choose between when letting an AI assistant reach their Honeybadger account. The user is the one who grants the access. This choice applies to Honeybadger's official MCP server, the Claude marketplace plugin for investigating production errors, querying logs, and managing dashboards and alarms.